Risk detection in self-hosted Claude Managed Agents looks for several categories of risk in agent sessions. Among them are data exfiltration, credential misuse, prompt injection, and sandbox escape; these four are examples and not the complete list. What it reports is called a finding, and every finding has three parts: what the agent did, the evidence, and a recommended fix.